An accounting app exposes a function called `rec_lookup`. The name says little, but its description mentions receipts, and it takes an argument named `vendor_id` described as the supplier on the receipt. The developer wants Claude to find functions only when they are needed, and worries that a cryptic name will leave this one invisible.

With the tool search tool on the Claude API, which loads tool definitions on demand, the name is only one of four things searched. Claude's search covers tool names, tool descriptions, argument names and argument descriptions. A search about receipts or suppliers can therefore match `rec_lookup` through its description or through the text attached to `vendor_id`. To use it, the developer includes `tool_search_tool_regex_20251119` or `tool_search_tool_bm25_20251119` in `tools` and sends the complete definition of `rec_lookup` with `defer_loading: true`. Both variants work on Claude 4.5 and later models.